"Only look at the manufacturers' own sites," says the prompt of an appliance-repair assistant, yet technicians still want a firmer limit than a sentence of instructions.

Claude Managed Agents restricts web search and web fetch with domain rules: `allowed_domains` lists permitted domains and `blocked_domains` lists excluded ones. The manufacturers' domains belong in `allowed_domains`. These rules have validation errors, so the developer's code should be ready to handle one when it submits a list. Two other controls also apply in a session: `allowed_hosts` and the web settings that the organization has chosen in the Console. If a site is unexpectedly unreachable, all of these deserve a look. Changes made mid-session have their own documented behavior, which the developer should confirm before editing the rules while a technician's session is underway.